**Q: Someone on a forum mentioned "extra usage" for Claude Code. I'm new and can't find anything by that name. What should I be looking for, and what do I type?**

Look for usage credits, which is the current Claude Code name for what was previously called extra usage. The command is:

```
/usage-credits
```

The forum post was using a deprecated term. "Extra usage" still shows up in older docs, blog posts and community content, so you may see it again, and you can read it as "usage credits" each time. Searching the Claude Code docs with the current name, usage credits, is the way to find material on it.